# Self-test: preserved thinking on the Claude API

Background: when a request replays a `thinking` block, the Claude API runs a prefix check on whether the earlier conversation is unchanged. The `thinking-binding-controls-2026-08-01` beta adds reporting and the `thinking.block_binding` setting.

**1. A request sends only the beta header, gets no error, and records `thinking_mismatch_allowed`. Was reasoning lost?**
No. The failure was recorded and nothing was dropped. Header-only runs are good for finding edits in production, but measuring what enforcement costs requires `block_binding.prefix_mismatch_behavior`, the only documented spelling.

**2. A test of 200 single-request conversations shows zero drops. Is the harness clean?**
Unknown. First requests replay nothing. Short turns may return no thinking block, and a harness that strips thinking gives the check no work. Read the replayed-thinking count before the drop count, every run.

**3. How should one turn be sent with tool use off?**
Send `tool_choice: {"type": "none"}` and never remove `tools`.

**4. May middleware relocate a `role: "system"` message to the top-level `system` field?**
No. The move invalidates every thinking block in the conversation, so the message stays where the caller placed it.

**5. A secret was removed from a history. Is `"drop_block"` enough?**
No, because that thinking stays in the stored history. Strip the affected blocks by hand. The same applies when thinking is off or the setting cannot be sent.

**6. Must a product with keep-tail compaction rewrite it?**
No. Without the `compact-2026-09-04` beta (on-demand compaction), keep-tail and background compaction have no append-only client-side form. Measure the current scheme, pick `error` or `drop_block`, and record the decision. After a summary your code writes, remove the kept turns' thinking or send `drop_block`.